**Q: How do I actually demonstrate that a claude-for-msft-365-install script left the add-in's stored data intact, instead of just asserting it in review?**

Use the snapshot diff from the plugin's `verify` skill. It records both the storage tree (`WebsiteData`) and the manifest tree (`wef`) against the real `$HOME`, before and after the run:

```bash
snap() {
  for app in Excel Word Powerpoint; do
    find "$HOME/Library/Containers/com.microsoft.$app/Data/Library/WebKit/WebsiteData" \
         -type f -exec stat -f '%N %z %m' {} \; 2>/dev/null
    find "$HOME/Library/Containers/com.microsoft.$app/Data/Documents/wef" \
         -type f -exec stat -f 'WEF %N %z' {} \; 2>/dev/null
  done | sort
}
snap > before.txt;  <run the script>;  snap > after.txt;  diff before.txt after.txt
```

The diff should show only the manifest you removed. Afterward, restore any planted files and diff again to confirm the machine was left as you found it.